A code simplifier, a verifier and a researcher are three examples of Claude Code subagents, the scoped helpers that take on repeated jobs inside a session. The code simplifier strips needless complexity after the main agent finishes. The verifier runs the app and checks behavior. The researcher explores the codebase and reports back without flooding the main context.